The commit is merged, and a developer at a dog-grooming booking service marks the task "lock outbound traffic to the proxy" as finished. The service's appointment MCP server uses a Claude Enterprise MCP tunnel installed with Helm, with the forward proxy earlier added under `mcpServers` in the egress policy, and so far only a file has changed.

One step is missing. Finishing the egress policy on a running stack has three steps, in order:

1. In `values.yaml`, set `networkPolicy.egress.anthropic` to the forward proxy's IP ranges and port.
2. Take the forward proxy, and only it, out of `networkPolicy.egress.mcpServers`.
3. Apply the change to the running tunnel stack.

The developer has done the first two. All three belong after the tunnel client's `doctor` check has shown each pod using the forward proxy, since the change removes the pods' direct route to Anthropic. The developer confirms that result before applying.